The `portfolio` command, part of the private-equity plugin in Anthropic's anthropics/financial-services repository on GitHub, accepts an argument that identifies the portfolio company to review. The front matter of its file gives this hint for the argument:

```
argument-hint: "[company name or path to financial package]"
```

When the user supplies a company name or a file, the command directs Claude to use it. When neither is supplied, Claude is told to ask the user for the portfolio company and its financial data.